Claude can build diagrams, charts, and interactive visuals directly in a conversation. The feature is in beta, and it is offered on Claude web and desktop. It should not be confused with image generation, since Claude does not create photos or illustrations as image-generation tools do. A chart of some figures or a diagram of a process is within scope, and it appears in the chat itself.